**So I revoked `Mail.Read` for Claude in Entra, figured that was the end of it, and Claude is still searching Outlook. Did the revoke fail?**

Not necessarily. In Claude's Microsoft 365 connector, more than one Microsoft permission can cover the same tool, so taking away one of them may leave the tool working. Your case is a known example: Outlook search can keep running through `Mail.ReadWrite` after `Mail.Read` has been revoked. Check for that kind of overlap before you revoke a permission from **M365 MCP Server for Claude**. On Team and Enterprise plans, you can also set the tool to **Blocked** under **Organization settings > Connectors** in Claude, which means Claude can't use it through this connector for any member.